Keeping a particular file away from the shell commands Claude runs in Claude Code takes an explicit step: you deny access to that file. Simply enabling the sandbox isn't enough, since sandboxed commands keep read access to most files on your computer by default, many credentials among them. This broad read access is the default behavior of Bash sandboxing, the Claude Code feature that applies operating system limits to Claude's shell commands.